Tracking down a planning deck, getting a file summarized along with its last-modified time, making a shared link for a folder, and setting up a file request for vendor invoices are everyday tasks a user can phrase in ordinary language to Claude. A fifth case involves cleanup: reviewing duplicate exports in a folder, with the instruction to ask before deleting anything. All five appear as example prompts in the marketplace listing for the Dropbox plugin for Claude.